**Q: Zoom Windows Meeting SDK, join error codes 0 through 3. Meanings?**

According to the Zoom plugin's troubleshooting guide for the Windows Meeting SDK, written for SDK v6.7.2.26830, code 0 is `MEETING_SUCCESS` and needs no action. Code 1 is `MEETING_FAIL_NETWORK_ERR`, a network error, and the advice is to check the internet connection. Code 2 is `MEETING_FAIL_RECONNECT_ERR`, which means that reconnection failed, so you retry joining. Code 3 is `MEETING_FAIL_MMR_ERR`, a multi-media router error, and the guide's only listed solution for it is to contact Zoom support. The guide also warns that error codes differ between SDK versions, so confirm your version before relying on these numbers.